**Is the organization ready for a customer-managed key?**

Having a key at a cloud provider is only part of being ready to add it to Claude Platform with the Admin API. Three conditions concern the organization:

1. Customer-managed encryption keys (CMEK) are turned on for it.
2. The Compliance API is on.
3. Anthropic has approved it for Access Transparency.

The third item depends on Anthropic's approval. Check the list before making the Admin API call that creates the external key.